**"Failed to start Claude Code" with the CLI present in the image**

The Claude Code CLI can exist in a container image and still refuse to launch for a deployed Claude Agent SDK service. Claude Code can't start from a binary that doesn't match the container's architecture or its libc (the C standard library). It also can't start from a file whose execute permission was lost during the image build.